Cowork attachments on Windows changed in Claude Desktop v6.28899.6 (2026-11-20) for files encrypted with EFS. The app stopped attaching such a file from a local drive other than the app's data drive, and from some sync folders. In that case the app says it couldn't attach the file. The message or scheduled task isn't cancelled: it goes ahead without the attachment, and Claude is told that the file is missing.